**Q: A colleague told me `/explore-data` treats a column as suspect when every value ends in 0 or 5. Is that true?**

Your colleague is right. The `/explore-data` skill in Anthropic's knowledge-work-plugins repository (data analyst plugin) calls this round number bias and says it suggests estimation rather than measurement. It is one of five red flags that suggest accuracy issues. The other four are:

- **Placeholder values**: 0, -1, 999999, "N/A", "TBD", "test" or "xxx".
- **Default values**: a suspiciously high frequency of a single value.
- **Stale data**: updated_at shows no recent changes in an active system.
- **Impossible values**: ages > 150, dates in the far future, or negative durations.

The skill describes its quality flags as heuristic, so not every flag is a real problem.